Shipping a newer bundled Claude Code CLI in the Claude Agent SDK for Python requires no code changes: a new package version can be released with just the updated CLI. What makes this possible is that the package version and the bundled CLI version are tracked independently by the GitHub Actions release workflow in `.github/workflows/publish.yml`.